Priya builds a Windows desktop app for remote language lessons on the Zoom Video SDK. She wants the app itself to speak into a session, as if it had its own microphone, and she would like working code to start from.

The Zoom plugin in Anthropic's knowledge-work-plugins GitHub repository, under `partner-built/zoom-plugin`, has what she needs. Among its Windows Video SDK examples is one called "Send Raw Audio", which gives complete C++ code for sending custom audio into a session as a virtual microphone. The file is `skills/video-sdk/windows/examples/send-raw-audio.md`.

For comparison, Priya can also look at Zoom's own code. The example names `VSDK_sendRawAudio`, found in Zoom's `videosdk-windows-rawdata-sample` repository on GitHub, as the official sample for this feature.